When a service account belongs to more workspaces than fit on one page, the Claude API hands back a cursor for continuing. Read the opaque string in the response's `next_page` field, send it as the optional `page` query parameter of the next request, and repeat until the field comes back null, which signals that the results are exhausted. This is how pagination works on List Workspaces For Service Account, the beta endpoint at `GET /v1/organizations/service_accounts/{service_account_id}/workspaces`.